**Claude Sonnet 5 is the exception for changing tools between turns**

Adding or removing tools while the cached prefix survives is not possible through this beta on Claude Sonnet 5, even though Claude Sonnet 5.5 and Claude Sonnet 5.6 allow it. The other models that allow it are Claude Haiku 5.5; Claude Opus 5.6, 5.5, 5 and 4.8; Claude Fable 5.2, 5.1 and 5; and Claude Mythos 5.2, 5.1 and 5. Those thirteen models are the ones supported by the Claude API beta named mid-conversation tool changes.